# How to publish an organization announcement in Claude Desktop

Claude Desktop v5.1231.0 (2026-11-10) added the managed configuration key `organizationAnnouncement`, an `object` that holds an organization announcement. That name is the MDM key for plist or registry deployment. A local file or bootstrap remote configuration uses `appearance.announcement` instead.

**1. Write the announcement.** It has four members: `title`, `body`, `placement` and `id`. The `placement` value is `inline` or `modal`, and the other three are strings.

```json
{
  "appearance": {
    "announcement": {
      "title": "New MCP servers",
      "body": "Two managed servers are now available.",
      "placement": "inline",
      "id": "mcp-november"
    }
  }
}
```

**2. Update every device before the key goes into a device profile.** Older Linux versions refuse a profile that holds any key they do not know. Older Windows versions refuse a profile made up only of such keys. After a refusal, the settings made in Setup stop applying too.

**3. Check whether this is the computer's first device profile.** The v5.1231.0 notes warned that a first profile, whatever it contains, also blocks WSL sessions. On macOS and Linux machines whose settings were made in Setup, it also cuts Code's shell commands off from the network until `coworkEgressAllowedHosts` is set in Setup.

**4. Handle WSL through device management.** The key that governs the block is `disableWslSessions`, a boolean. The v4.23118.0 (2026-11-05) notes stated that the app reads it from an MDM profile only, and ignores a value from a local configuration file, a bootstrap server or the Admin Console. The later v5.11492.0 (2026-11-12) notes added that a first profile blocks WSL sessions until this key is set to `false` machine-wide.